**Why a 401 ends token reuse in Claude Tag and a 403 doesn't**

Answering 401 stops Claude Tag from reusing a federated agent access token at your gateway, whereas a plain 403 leaves that token unrefreshed. Without a 401, one token serves a session's requests to that gateway for roughly five minutes. The visible result is expected behavior: requests a few minutes apart show up in your logs carrying an identical token ID, the `jti` claim.